Nadia manages the machines of a contractor team whose Claude Code usage should all be reported under one claude.ai Project. Developers keep replacing the company default with their own choices in personal and repository settings. Setting `attributionProject` in managed settings (Claude Code v2.1.305 or later) closes that route:

```json
{
  "attributionProject": "0189c4f2-7d3a-7b1e-9c5d-2f6a8b0e1d34"
}
```

With this in `managed-settings.json`, developers can't choose a different Project through their settings files or the `--settings` flag. A Project set with the `/project` command doesn't override it either.

One path stays open: a developer can still pick another Project by setting the `CLAUDE_CODE_ATTRIBUTION_PROJECT` environment variable before starting Claude Code, because that variable ranks above settings files. Nadia should therefore treat the managed value as a limit on settings and not as a complete lock. Reporting by Project needs an Enterprise plan and eligibility for Project tags.